**I talked to Claude about some hard personal stuff this month. I'm nervous about opening my recap and seeing "30% grief" on a chart. Does it do that?**

It is designed not to. Claude's monthly recap, found under Reflect in Settings, includes a breakdown of the topics you brought to Claude with percentages, but sensitive or distress-related subjects get different handling. The recap is built not to lead with them and not to itemize them with counts or percentages. Where appropriate, support resources appear alongside the recap. The feature is available on Free, Pro, Max and Ultra plans when memory is turned on.